On legal settlements and litigation, the datapack-builder skill in Anthropic's investment-banking plugin (financial-services repository) permits an add-back to EBITDA if the matter is a truly isolated incident. It directs Claude to document the nature of the settlement and to assess recurrence risk, distinguishing one settlement from a pattern of litigation. Claude is also told to consider whether the cost is part of the normal course of business.